Readers of a sports site began complaining about match recaps last week, and the developer wants to line those complaints up against the dates when the recap agent changed. Version numbers and creation times are all he needs.

For Claude Managed Agents, the Anthropic CLI lists an agent's versions with `ant beta:agents:versions list`, and two flags trim the output:

```sh
ant beta:agents:versions list --agent-id "$FIRST" --transform '{version,created_at}' --format jsonl
```

`--agent-id` takes the agent's ID, held here in the variable `FIRST`. One way to fill it, when the first agent listed is the right one, is `FIRST=$(ant beta:agents list --transform id -r --max-items 1)`. The GJSON path `{version,created_at}` keeps only those two fields, and `--format jsonl` writes the result as JSON lines.